Flipped, blurry, and noisy images can be handled with bash and crop tools, and Claude Fable 5 has been trained to use those tools for that purpose. For a developer whose application reads detailed screenshots, web application interfaces, or dense technical images, Claude Fable 5 delivers substantially higher accuracy than Claude Opus 4.8, frequently while spending fewer output tokens. Together these make up the model's vision improvements.